**How a claude.ai approval can turn on writes in Claude Desktop on 3P**

Write actions can become available to all remote Microsoft 365 connector users in a tenant even though the administrator meant the approval only for claude.ai. Tenant-wide consent to write scopes such as `Mail.Send` carries across the two products. The admin consent link used during setup accepts the full list of requested permissions, and so does the **Grant admin consent for {your organization}** button on the connector app's **Permissions** page. The effect is shared because claude.ai and Claude Desktop on 3P use the same app in Microsoft Entra, **M365 MCP Server for Claude**.